**Questions and Answers: The People Who Won Claude Opus 4.8 Build Day**

**Which teams placed?**
Anthropic's article of June 17, 2026 lists three two-person teams from the Claude Opus 4.8 Build Day hackathon. Holly Tang and Austin Burgess came first with Tekton, Tanmayi Priya Dasari and Tejas Prabhune came second with Sim Francisco, and Jake Stevens and Mauricio Pereira came third with Custom Universe.

**Which pair met at the hackathon itself?**
Stevens and Pereira did. Stevens is a computer-vision graduate of the Rochester Institute of Technology and runs Luminal, a startup that works on speeding up AI models. Pereira studied robotics at MIT and runs Coat Robotics. He supplied the problem behind their 3D scene engine, namely that robotics still lacks training data and that building synthetic environments is hard.

**How did the Sim Francisco builders know each other?**
Dasari and Prabhune met through the Machine Learning club at UC Berkeley, where both major in electrical engineering and computer science. Prabhune is building a post-training company, and their synthetic model of San Francisco's population doubles as a test for it. He is working out whether simulated personas can stay consistent enough to train models on long-horizon tasks.

**How did the Tekton partnership form?**
Tang and Burgess met a month before the hackathon, in line for coffee at a Code with Claude event. Tang is a designer who has been helping with Burgess's startup, Pearl. She had prototyped one 3D building reconstruction, and he scaled it to handle any building end to end.

**Did the Tekton team finish everything?**
They did not. They worked in stages, starting with the Notre-Dame spire rendered at scale, and ran out of time before completing the cathedral. They want to open-source Tekton for museums, historians, nonprofits and governments.